**I'm new to hooks in Claude Code. I have one script that installs our tooling once in CI and another that should run whenever somebody starts a session. Both sound like "setup" to me. Do they go on the same event?**

They belong on two different events. Put the CI install script on the `Setup` hook event, which is meant for one-time dependency installation or scheduled cleanup that you trigger explicitly from CI or scripts. You trigger it by launching Claude Code with `--init-only`, or with `--init` or `--maintenance` alongside `-p`. The script that should run for each session goes on `SessionStart`, the event for per-session initialization. Despite its name, `Setup` doesn't fire on every launch, so per-session work placed there would be missed.